**Q: Am I right that JetBrains sees the Claude API skill as useful in both its IDEs and Junie, not only one of them?**

You are. JetBrains said that with the Claude API skill, developers on JetBrains IDEs and on Junie can turn a Claude API upgrade into "a guided IDE workflow." It named two benefits for teams. One is a stronger first pass at the upgrade. The other is help avoiding version-specific mistakes, the kind that JetBrains said normally show up in cleanup rounds. The skill, also written claude-api, is Anthropic's package of knowledge for writing Claude API code, and these claims about its effect come from JetBrains.